**How to ask Claude for web data with the Nimble plugin**

The Nimble plugin from the Claude marketplace is driven by plain requests to Claude. Its listing gives four kinds of request and one command.

1. **Fetch or scrape a page.** Supply a URL and say, for example, "scrape the product listings from this URL". Nimble's Web Expert skill, which handles one-off fetches, real-time lookups and live research, can extract content from any URL.

2. **Search the web.** A sample request is "search for recent funding rounds in AI startups". Web Expert runs searches across eight focus modes: general, coding, news, academic, shopping, social, geo and location.

3. **Discover the URLs on a site.** Ask something like "map all blog post URLs on example.com". This corresponds to site mapping, Web Expert's way of finding URLs. The same skill can also bulk-crawl entire sections of a website.

4. **Build a reusable extractor.** For data that will be needed repeatedly, a request such as "build an agent to extract job listings from LinkedIn" asks for an extraction agent that can be used again.

For a quick web lookup there is also the `/search` command, typed with the query after it:

```
/search latest Python release notes
```